**In the command for adding Asana to Claude Code there's nothing after the secret flag. Where do I put my secret, and where does it end up?**

The empty flag is intentional. When you add Asana's V2 MCP server with `claude mcp add`, passing `--client-secret` with no value triggers a hidden prompt, and you paste your Client Secret there. The secret is then stored in your operating system's keychain.

```bash
claude mcp add --transport http \
  --client-id YOUR_CLIENT_ID --client-secret \
  --callback-port 8080 \
  asana https://mcp.asana.com/v2/mcp
```

The Client Secret is the one you copied from your OAuth app in the Asana developer console. Because the hidden prompt needs a real terminal, run the command in your own terminal.